PGA – Play Golf is an app listed among the plugins in the Claude marketplace, where it carries the tagline "Find a golf coach." Its job is to connect a golfer with a PGA of America Golf Professional for personalized coaching. The match takes four things into account: the golfer's goals, skill level, location and schedule. The listing includes an "Add to Claude" link.